**When Anthropic's suggested prompt lets Claude Fable 5.1 commit tests**

Anthropic's suggested scope prompt for Claude Fable 5.1 permits committed tests in two cases: the task requests them, or the repository already holds tests for that kind of change. It also sets their size:

```text
Commit tests only where the task asks for them or this repository already keeps tests for this kind of change, sized like the neighboring test files — roughly one focused test per stated behavior — and don't turn scratch checks into additional permanent test files.
```

Verification itself stays unrestricted. The model may write throwaway scripts to check its work.